A kayak-route planner's agent unpacks river charts with a shell command into `/mnt/memory/charts/`, since the parent folder is writable. The developer expects the charts to be there next week, yet they appear in no store.

In a self-hosted Claude Managed Agents (beta) sandbox, only the directories that the worker creates for attached memory stores are synced, such as `/mnt/memory/user-preferences/`. The rest of `/mnt/memory/` is not scratch space. The worker's file tools refuse to write there. A shell command is different: its output there is never synced to any memory store.

Temporary files like unpacked charts belong in the agent's working directory. Notes that should last belong inside the `mount_path` of an attached store, where the worker uploads them at its next sync.